**Q: My server has to read files on people's laptops, and most of them don't have Node or Python. How should I ship it?**

Ship it as an MCPB. The `build-mcp-server` skill, from the mcp-server-dev plugin in anthropics/claude-plugins-official, defines MCPB as a local MCP server packaged with its runtime, so users don't need Node or Python installed. It calls this "the sanctioned way to ship local servers."

The skill recommends MCPB when the server must run on the user's machine, and it lists four cases: reading local files, driving a desktop app, talking to localhost services, or needing OS-level access. Reading files on laptops is the first of those. For the packaging itself, the skill has Claude hand off to a second skill, `build-mcpb`.